The Anthropic SDK for PHP (repository anthropics/anthropic-sdk-php) consists mostly of generated code, meaning code produced by a generator rather than written by hand. Contributors can still modify it, and their modifications are persisted between generations. The repository's CONTRIBUTING.md attaches a warning to this: manual patches may result in merge conflicts with changes that come from the generator.